**How can I see only what Claude edited in one turn, instead of everything, in Claude Code's diff panel?**

Use the `source` picker in the header of the diff panel, which `/diff` opens in fullscreen rendering on Claude Code v2.1.287 or later. Click the picker, move to a turn with `Up` and `Down`, and press `Enter`. The turns carry labels `T1`, `T2`, and so on. Choosing `Current` brings back the working-tree view. You won't see the picker until Claude has edited files. Turn views reflect Claude's file edits only, so changes Claude made through a shell command appear just under `Current`.